**`block.type == "text"`: extracting an agent's answer (Anthropic Python SDK)**

`block.type == "text"` is the filter that locates the user-facing answer once a Claude agentic loop has ended, which happens when `stop_reason` stops being `"tool_use"`. Apply it to the `content` list of the last response with `next(...)`, which yields the first matching block. The `.text` attribute of that block is the string to display.

```python
final_text = next(block for block in response.content if block.type == "text")
print(final_text.text)
```